**Q: I'm translating a Python service to Go and PHP. Does `workspace_id` keep its spelling in the Google Cloud clients?**

It doesn't. The beta SDK clients for Claude Models on Google Cloud (Anthropic managed) spell the options per language:

| Language | Project | Workspace ID |
|---|---|---|
| Python, Ruby | `project` | `workspace_id` |
| TypeScript, PHP | `project` | `workspaceId` |
| Go | `Project` | `WorkspaceID` |
| C# (`GoogleCloudClientOptions`) | `Project` | `WorkspaceId` |

Your PHP port uses `workspaceId`, and your Go port uses `WorkspaceID` with a capital D:

```go
client, err := googlecloud.NewClient(ctx, googlecloud.ClientConfig{
	Project:     "my-project",
	WorkspaceID: "wrkspc_...",
})
```

In every language, a value handed to the constructor beats the corresponding environment variable, such as `ANTHROPIC_GOOGLE_CLOUD_WORKSPACE_ID`.